**Q: Which ready-made Cowork plugins were new in February 2026?**

Anthropic named ten when it expanded Cowork's library of pre-built plugin templates on February 24, 2026: HR, Design, Engineering, Operations, Brand voice (by Tribe AI), Financial analysis, Investment banking, Equity research, Private equity, and Wealth management. Plugins, in Anthropic's description, turn Claude into specialized agents for a role or department, and the expansion was meant to let more knowledge workers find value in Cowork. Anthropic said each template was designed with practitioners in the relevant field, so that workflows, terminology, and outputs reflect how that work actually gets done.